Fixers, in the survey build step of Anthropic's Claude Code Migration Kit, are the workers that write patches for build errors. The prompt `prompts/05-survey-build.md` tells Claude to fan them out per module slice, a slice being the part of the error queue that belongs to one module. The prompt specifies that fixers have **no compiler access**. They write their patches from two inputs only: the error text and the source.